A high school chemistry teacher has a slide presentation on acids and bases that he made three years ago. The order no longer matches how he teaches the unit, two slides are too wordy, and the lab safety part has no pictures. He wonders whether a chat-based tool would force him to start over.

The Beautiful.ai plugin in the Claude marketplace would not, going by its listing. The plugin builds and edits presentations in the chat, and the listing says it can keep going on a deck it has just built or on any deck the user already has. The edits it names are rewriting, adding or redesigning slides, adding images and restructuring. The teacher could ask in the chat for the wordy slides to be rewritten, images added to the safety part and the deck restructured into his new order.